**Five questions a share-price tool's description answers**

What does the tool do? It retrieves the current price for a ticker symbol. Which inputs are valid? Symbols of publicly traded companies on a major US exchange like NYSE or NASDAQ. What comes back? The latest trade price in USD. When is it appropriate? When a user asks for a specific stock's current or most recent price. What is missing? Any other stock or company information. The parameter is explained too:

```json
"ticker": {
  "type": "string",
  "description": "The stock ticker symbol, e.g. AAPL for Apple Inc."
}
```

These answers form the good description of the Claude API example tool `get_stock_price`.